**Two clocks: when an attestation happened and when you stored it**

Every Security posture activity (`org_security_control_attestation_updated`) in the Activity Feed of Anthropic's Compliance API has a `created_at`. On an activity whose `action` is `attested`, that is the time a person recorded their attestation, a statement about a security control. An integration has a second timestamp of its own: the time it stored the activity. The two can be far apart, since these activities may become queryable later than the feed's usual 1-minute indexing lag.

The gap affects collection first. An integration that only requests activities newer than its last position has already moved past a late one, and it never looks back. Ingesting the entire feed without a filter does not change this. The remedy is to re-read 4 hours on each run and 15 days once a day; the daily pass also picks up an activity that becomes queryable up to 14 days after its `created_at`.

Overlapping windows return the same activities repeatedly, which makes deduplication on `id` mandatory. You can confirm it directly: once the loop has stored a particular activity, a repeat run should leave it alone and store no second copy.

Alerting is affected too. A late activity carries a `created_at` that is already in the past when it reaches a security information and event management (SIEM) system. Alerts can use the stored time instead, as Anthropic's "Detect changes in Security posture" describes.

For a team whose integration already reads the full feed, late arrival is one of two things to check. The other is that the handler passes through any `type` or field value it does not recognize.